**Questions and answers: company research with Twelve Data**

*What is Twelve Data?*
It is a connector in the Claude marketplace that supplies Claude with global financial market data, including company fundamentals.

*What counts as fundamentals?*
The term covers information about a company's finances and people. Through Twelve Data, Claude can access the income statement, the balance sheet and cash flow. It can also reach earnings history, analyst ratings, insider transactions and key executives.

*Which tools relate to companies?*
Five carry names that point to the company and its numbers: `get_company_info`, `get_company_news`, `get_financials`, `get_statistics` and `get_analyst_data`. The name `get_regulatory_data` also appears in the tool list.

*And corporate events?*
Four tools are named for them: `get_earnings`, `get_dividends`, `get_splits` and `get_ipo_calendar`. Together with the six above, they make ten company and corporate-event tools.

*Is every fundamentals dataset free?*
Not all of them are. A free API key can be obtained at twelvedata.com, while extended fundamentals are one of the premium datasets that paid plans unlock. Paid plans also bring global exchange coverage, real-time data and higher rate limits.

*Who uses it?*
According to its marketplace listing, Twelve Data has thousands of users worldwide, and the listing names three groups: developers, quant researchers and financial professionals.